**My roadmap has the next MCP spec release in December 2026. Is that still right?**

That target is outdated under SEP-3398, the Model Context Protocol (MCP) process proposal created on 2026-09-17 and accepted on 2026-10-14. It proposed moving the specification release previously targeted for December 2026 to March 30, 2027, the last Tuesday of March. Treat the exact day as subject to confirmation in the transition calendar, which the initial release managers publish. The proposal stated that the last specification release was on July 28, 2026, and that the first cycle uses the planning completed in August 2026.